`'INVALID_OPERATION'` as the `type` of an error from `startShareScreen`, together with a `reason` that includes `'extension'`, has a specific meaning in the Zoom plugin's Video SDK for Web example. It indicates that a Chrome extension is required, which applies to legacy browsers. The example logs the install link found in `error.extensionUrl` and then rethrows the error.

```javascript
try {
  await this.stream.startShareScreen(canvas, { audio: true });
} catch (error) {
  if (error.type === 'INVALID_OPERATION' && error.reason?.includes('extension')) {
    console.log('Install extension from:', error.extensionUrl);
  }
  throw error;
}
```